Anthropic's guide "Skills explained," dated March 5, 2026, addresses the case where several agents or conversations need the same expertise, such as security review procedures or data analysis methods. Its advice is to create a Skill, a folder of instructions, scripts and resources that Claude loads when relevant, and not to build that knowledge into individual subagents. Subagents are specialized AI assistants with their own context windows, system prompts and tool permissions. The guide's reason is that Skills are portable and reusable, while subagents are purpose-built for specific workflows.